After changing only the model name from Claude Opus 4.6 to Claude Opus 5.5, the author of a C# desktop app for screenwriters finds `thinking` blocks, which hold the model's reasoning, in his responses. He never asked for reasoning in either version.

Leaving the parameter out does not mean the same thing on every model. The parameter is `thinking` in the Claude API and `Thinking` in the C# and Go SDKs. When it is omitted:

- Thinking is on for Claude 5 and later models and for Claude Mythos Preview.
- Thinking is off for other models, which includes Claude Opus 4.6.

His unchanged request therefore went from no thinking to thinking. Before trying to switch it off, he should check his model's support, because whether thinking can be turned off, and at which effort levels, depends on the model.